**What if the MCP server's operator adds new tools later?**

*We connect to a third-party MCP server from Claude Managed Agents. I'd rather the agent not pick up new tools before we've looked at them.*

Turn tools off by default and opt in by name. Claude Managed Agents (beta) enables all of a Model Context Protocol (MCP) server's tools unless told otherwise, so set `default_config.enabled` to `false` on the `mcp_toolset`:

```json
{
  "type": "mcp_toolset",
  "mcp_server_name": "github",
  "default_config": { "enabled": false },
  "configs": [{ "name": "add_issue_comment", "enabled": true }]
}
```

Anything the operator adds stays off until you review it and list it in `configs`. The same setup suits a server with a large tool catalog when your agent needs just a handful.